The ticketing vendor behind a concert-venue assistant has announced that its MCP server is moving to a new address. The developer looks for a way to edit the address on the saved login and finds none.

In Claude Managed Agents, that login is a credential in a vault, the store that holds secrets for sessions. Its `mcp_server_url` is an immutable key, as are `secret_name`, `token_endpoint` and `client_id`. Changing any of them takes two steps:

1. Archive the existing credential. Archiving purges its secret and frees its key for a replacement.
2. Create a new credential with the new `mcp_server_url`.

The developer needs the secret in hand for the second step. Vault secrets are write-only, so the value cannot be read from the old credential, and archiving removes it. Changes limited to secret values or `display_name` need only an update.